Before adding anything to Claude, a restaurant owner has two questions about his charitable fund. Will he have to set up a second account with a new password? And could asking about his balance alter something by accident?

The Claude marketplace listing for Daffy MCP, the plugin that connects Claude to the donor-advised fund Daffy, addresses both. It states that everything runs through the user's existing Daffy account with their normal login, so the owner signs in as he usually does. It also states, "Read-only questions never change anything." Asking for his balance or looking over past donations is that kind of question. The statement covers read-only questions specifically; the plugin's tool list also includes one named `cancel_donation`.